Replay Theater, a Claude Code mod (a plugin with hooks and UI), began as one of ten mod ideas that Claude wrote. The pitch was "Scrub through what Claude just did": a timeline of edits using `ui.render` on `Pane` with `Button` elements, each edit recorded from `tool.call`, so a developer could review a long run in a minute. One short build prompt picked it and two other ideas by number:

```text
implement 1,2,7. give me zips for them. test them in claude code and get me screenshots of what they look like when used.
```